**Questions and answers on Base44**

*What is Base44?*
It is an app-building platform, powered by Claude, that appears in the Claude Marketplace. With it, teams inside an organization can build their own internal apps, ship them and keep them running, and no developer is required.

*Can a team make AI tools with it?*
Yes. Internal AI assistants are one of the uses named in the Base44 listing. They are AI tools built for a specific team need, and three examples are given: a policy Q&A bot, a pre-call briefer and a contract generator. The listing says of these assistants, "Each one works on your own internal data."

*Is it only for new apps?*
No. Base44 is also presented for legacy system replacement, meaning the rebuilding of internal tools that have become outdated. The listing says such a tool can be rebuilt with a modern interface and current integrations, without going through a full development cycle.

*How does an organization buy it?*
Base44 is available through the Claude Marketplace. An organization that has an existing Anthropic commitment can apply that commitment to Base44 there. The listing also states, "Everything runs on your existing Anthropic credits."

*Does the commitment option apply to every buyer?*
It is stated conditionally. The listing's wording is "If you have an existing Anthropic commitment, you can apply it here," so the option concerns organizations that already hold one.